Once a delete has begun on an Amazon S3 bucket used as customer-owned storage in the Enterprise Frontier Safeguards beta, the Claude Console displays **Deleting**. To detect the same thing through the Admin API, look at a bucket whose `status.type` is `draining` (previously used by a workspace, currently by none). Its `status` carries an extra field that is `true` at that point, named `removal_started`.